**I assumed a tunnel managed with Anthropic's Terraform provider can only trust one CA certificate at a time. Is that right?**

No. A tunnel can hold up to two certificates that are not archived. The second slot exists for rotation: a new `anthropic_beta_tunnel_certificate` can be registered while the old one is still in the trusted set, so one replaces the other without a gap. Two is the ceiling, and it applies to certificates that have not been archived. Each of these certificates is a CA certificate that the server certificate of the gateway in your network must chain to.